**What's the string starting with `sk-ant-` that my teammate's script won't run without?**

That is a Developer API key, a secret that lets your code call Claude through the Claude API. You create one in the Claude Console, on the API keys page at `platform.claude.com/keys/api-keys`, provided your role allows key creation. Once you have it, put it in the `ANTHROPIC_API_KEY` environment variable:

```bash
export ANTHROPIC_API_KEY="sk-ant-..."
```

The Claude SDK and the CLI both read that variable. Because the key is a secret, store it somewhere safe, such as a secrets manager. This applies to the Claude API; access to Claude through a cloud platform follows that platform's own authentication steps.